**Breaking down Claude Code telemetry by plan and seat**

From v2.1.317, Claude Code's OpenTelemetry metrics and events can show which plan and seat a session uses. A session on a claude.ai Team or Enterprise sign-in can carry `premium`, `standard`, `usage_based` or `other` in `anthropic.seat_type`. A session on a claude.ai sign-in can carry `pro`, `max`, `team` or `enterprise` in `anthropic.plan`. Each value is included when available. Sessions without a claude.ai sign-in have neither attribute, and a sign-in that isn't Team or Enterprise has no seat type.